**Can caching shrink my prompt enough to land in a cheaper length bracket?**

*Idea: cache 95,000 tokens of background, send 8,000 fresh tokens, and get billed as a small prompt.*

It won't work that way. When a Claude model is priced by prompt length, both cache reads and cache writes count toward the request's prompt length, so caching hides nothing from the threshold.

Take Claude Haiku 5.5, which has one set of prices for prompts up to 100,000 tokens and another for prompts over 100,000 tokens. Your request totals 103,000 tokens whether the 95,000 are being written or read, which puts it in the higher bracket. Cache hits there cost $0.05 / MTok instead of $0.01 / MTok. That is still cheaper than the bracket's $0.50 / MTok base input price.